**Keeping macros and mixed formatting when editing with openpyxl**

Two things can disappear from a workbook loaded in openpyxl with default settings, according to Anthropic's xlsx skill: the macros in an `.xlsm` file, and formatting where only part of a cell's text is bold or italic. Each has its own remedy at load time. Macros survive when `load_workbook` receives `keep_vba=True`. Partial bold or italic survives when it receives `rich_text=True`, after which those cells return a `CellRichText` value where code might otherwise expect a `str`.